**`max_lines=100` in the `truncate_output` helper**

The `max_lines` parameter of `truncate_output`, a sample Python function for applications implementing the Claude API bash tool (`bash_20250124`), sets how many lines of command output are kept. Its default is 100. Longer output is cut before it is returned to Claude, which prevents token limit issues, and a notice states the full line count.

```python
def truncate_output(output, max_lines=100):
    lines = output.split("\n")
    if len(lines) > max_lines:
        truncated = "\n".join(lines[:max_lines])
        return f"{truncated}\n\n... Output truncated ({len(lines)} total lines) ..."
    return output
```

Output within the limit comes back unchanged.